# What a restored Claude for M365 store does not bring back

An IT administrator can restore the store that the Claude for M365 add-in used before a Microsoft 365 update on Windows gave it empty storage. The result is not always the state the user remembers, and the gaps fall into two groups.

The first group is settings, and it affects everyone. A restore recovers the add-in's IndexedDB databases, which contain chat history, uploaded skills and the add-in's other databases. Settings live elsewhere, in the browser's local storage, and the restore leaves the current local storage as it is. The Instructions text, and in Outlook the Writing style text, therefore keep whatever was entered after the update. The user types earlier values in again, from a copy if one was kept.

The second group is conversations that are restored but not listed. This applies to third-party platform deployments where the user has no Claude account sign-in, and the outcome depends on what each conversation was saved under.

| Saved under | When the add-in lists it |
| - | - |
| A per-installation identifier | It stays on disk, unlisted. The new local storage came with a new identifier |
| The Entra ID sign-in | Once Office supplies the sign-in, which a build without nested app authentication never does |
| A different connection, for example an earlier gateway URL | When that connection is in use again |

The last row carries a risk for Outlook users. Signing out in order to change the connection deletes Outlook conversations, and conversations that the administrator has just restored are deleted with the rest.